A backend developer is adding Claude API calls to a booking service with help from Claude Code. On an older version, he found that loading the built-in reference material for the API took an enormous amount of context, the token space that a conversation has to work in.

Updating to Claude Code 2.1.234 or later addresses this. That release cut the context cost of loading the built-in `claude-api` skill from ~200k+ tokens to ~25k. The saving comes from how the skill handles its reference docs: they are now loaded on demand. Both token figures are approximate, as Anthropic's changelog gives them.